An engineer inherits a comic-publishing tool that sends page artwork to Claude for caption suggestions. The network logs show several Anthropic URLs, and he wants to annotate which calls leave artwork in storage and what data handling terms cover them.

The path to look for is `/v1/files`. It is the endpoint of the Files API, which stores an upload and returns a `file_id` for reuse in Messages requests. The Files API's data handling status applies to this endpoint, and it has two parts: not eligible for zero data retention, and not eligible for HIPAA.

He marks `/v1/files` with both statuses in his notes. He adds that artwork uploaded there is retained until it is explicitly deleted or reaches its configured expiration. To see what the tool has already stored, he lists the files, which is a free operation:

```
GET /v1/files
```